**Q: In StockPilot, I assumed Claude would look up each supplier with a tool call and then think through the trade-offs in writing. Isn't that how the `supplier-selection` skill works?**

No, the skill rules out both of those. The `supplier-selection` skill in Anthropic's StockPilot workshop (anthropics/cwc-workshops) takes the position that "Ranking suppliers is arithmetic, not judgment." It instructs Claude to write a short Python script and run it through code execution to compute the ranking.

Three habits are explicitly off the table: reasoning about the ranking in prose, calling a tool once per supplier, and comparing quotes by describing them. The script instead reads the workshop's CSV files, scores every candidate supplier for the product in question, and prints the winner.